The persistent session behind a Claude API bash tool implementation is one long-lived bash process, owned by your application, inside which every command from Claude runs. In Python, `subprocess.Popen` starts `/bin/bash` with piped input and output in text mode:

```python
import subprocess

process = subprocess.Popen(
    ["/bin/bash"],
    stdin=subprocess.PIPE,
    stdout=subprocess.PIPE,
    text=True,
)
```

This excerpt shows only the arguments that set up the pipes. Since the process stays alive between tool calls, state carries over: once `cd /tmp && pwd` has run, a later `pwd` still prints `/tmp`.